To put Claude into every unit's daily work while avoiding a security escalation, the Claude Academy example company Pluto splits its Claude Enterprise grants. Claude chat and Claude Cowork go to all groups. Claude Code reaches Engineering and Platform first, and the regulated payments-eng group receives it only after visibility reporting is running. Write-access connectors are also withheld from payments-eng, which gets read-only ones under Pluto's per-group connector scoping. The effect on adoption is not significant. These choices form Pluto's Access decision.